Extended thinking has no shortcut for easy prompts. In this deprecated Messages API mode, turned on with `thinking.type: "enabled"` and `budget_tokens`, a supporting model such as Claude Opus 4.5 thinks at the start of every assistant turn, whether the request is hard or trivial. A simple request therefore still opens with thinking, though the model can stop well short of the budget because the budget is only a target.